Priya leads a small data team and wants everyone to see the same ordered rows when choosing a model. She commits the rows to the repository's Claude Code settings file, and nothing changes for anyone.

The setting is `modelPicker`, which requires Claude Code v2.1.242 or later. Claude Code ignores this key in shared project settings (`.claude/settings.json`) and in project local settings (`.claude/settings.local.json`). It reads the key from three sources only, highest first: managed settings, the `--settings` flag, and user settings (`~/.claude/settings.json`).

The value is one ordered list of rows plus a replace flag, and Claude Code never merges rows from two sources. It takes the whole value from the highest of those three that defines it. Priya can have each teammate put the key in their user file, or ask an administrator to deploy it through managed settings.